**Default prompt or custom `instructions`: choosing how Claude summarizes**

In threshold compaction (beta, header `compact-2026-01-12`), the Claude Messages API writes a summary of the conversation when input tokens reach a threshold. The prompt behind that summary is either the model's default or the string you set as `instructions` on the `compact_20260112` edit. The two cannot be blended, because a custom string fully replaces the default.

**Keep the default when general continuity is the goal.** The wording varies by model, yet every default asks for a summary wrapped in `<summary></summary>` tags containing what Claude needs to continue the task in a later context window.

**Keep the default when the summary depends on earlier reasoning.** Given custom `instructions`, these models summarize from the visible conversation only: Claude Fable 5.2 and 5.1, Claude Mythos 5.2 and 5.1, Claude Opus 5.6 and 5.5, Claude Sonnet 5.6 and 5.5, and Claude Haiku 5.5. A detail that appears only in an earlier thinking block will not make it into their summaries.

**Write your own when specific material should be prioritized.** A coding assistant might use this edit:

```json
{
  "type": "compact_20260112",
  "instructions": "Focus on preserving code snippets, variable names, and technical decisions."
}
```

**If you write your own on Claude Opus 5.6 or Claude Sonnet 5.6, restate the protections.** On those two models the default prompt tells Claude to omit values that the system prompt or system messages say not to reveal, to retain the rule guarding each value, and permits including what the user shared. Your prompt should give the same directions.

Neither choice makes a summary safe to display. Confidential values can still appear in it, so it should stay away from end users.